S3 Inventory can deliver its daily reports for an Enterprise Frontier Safeguards (beta) customer-owned storage bucket because Amazon S3 is allowed to call `kms:GenerateDataKey` for that account and bucket. When you build the setup with your own tooling, you need this permission on a key that is symmetric, single-region, has rotation on, and shares the bucket's AWS account and region. The permission, together with your account's right to administer the key, comes from copying the key policy in the CloudFormation template downloaded from the Claude Console.